Climate modelers at Ingrid's university send heavy jobs to a campus cluster, and they did so from the standalone Claude Science app. After the move into Claude, one of them finds the cluster missing and asks Ingrid, the admin, whether she has to enable **Remote Control** to get it back. She would prefer to leave that off.

She can. **Remote Control** is a separate setting from **SSH**, so an admin can keep it off and still allow SSH. Where SSH is available, the organization's **SSH** setting from the standalone app carries over to Claude Science in Claude. The individual connections don't: members connect each machine again, which is what the modeler needs to do for the cluster. If the organization uses custom roles and had the standalone app turned on, Ingrid must also turn on **Connect to SSH hosts** for every role that needs SSH.